**When Klaviyo email delivery or engagement changes**

A shift in the delivery of Klaviyo emails, or in engagement with them, calls for a diagnosis, and a plugin in the Claude plugin marketplace includes a skill for that purpose. According to the listing, the diagnosis draws on complaint and suppression signals, the status of the branded sending domain, and redacted reports. Within Klaviyo Skills – Automations.app, the skill goes by `klaviyo-deliverability`.